Blocking Web Fetch for a single site, subdomains included, takes two entries in Claude Desktop on third-party (3P), one for the bare domain and one for names like `www.example.com`:

```json
["WebFetch(domain:example.com)", "WebFetch(domain:*.example.com)"]
```

Both go in the `disabledBuiltinTools` list. Code sessions honor them, and the Claude tab does as well when the app is version 20.24353.0 or later. Web Search and a task's shell commands fall outside these entries and aren't restricted by them.